The `ant` CLI switches to Claude Platform on AWS when it sees one of four things: the `--aws-region` flag, the `--aws-workspace-id` flag, the `ANTHROPIC_AWS_WORKSPACE_ID` variable, or an AWS API key. `AWS_REGION` and `AWS_PROFILE` do not trigger the switch by themselves, because most AWS machines have them set for unrelated reasons. Even with a selector present, `ANTHROPIC_API_KEY`, an auth token, a `--profile` profile or Google Cloud settings take precedence.